**"Staging passed, so can we ship it?"**

At a bike-share company, a release manager notices that the maintenance agent's code creates a session from its `limited` cloud sandbox, a call that Claude Managed Agents (beta, header `managed-agents-2026-04-01`) lists as failing. The staging run succeeded, and she wants to leave it alone.

A passing run proves little, because the Claude API errors follow a schedule. Before December 14, 2026, the only ones in effect are those marked "already fails": memory store writes, validating an `mcp_oauth` vault credential, and creating or updating one with a `refresh` block. The remaining errors reach sandboxes in stages from that date, so the call may keep working for a while after it.

Her team should move the session-creation call out of the sandbox now, along with any other listed call that still succeeds.